A genealogy app asks Claude to turn census notes into a family chart file on Monday. On Tuesday a new request says "add the cousins to the chart," and the script in the uploaded instruction folder finds no chart to edit.

Agent Skills run in the code execution container, and that environment is isolated. Each Messages API request gets a fresh container unless it specifies the ID of an existing one. Tuesday's request listed the same Skill in the `container` parameter but gave no container ID, so it started in a new container and not in Monday's.

For work that builds on an earlier step, the app should keep track of the container used and specify that existing container ID in the follow-up request. For unrelated jobs, such as charts for two different families, leaving the ID out gives each request its own fresh container.